Only one platform leaves both the Claude Fable and Claude Mythos families off its list of models that accept `status: "running"` tool results, and that is Microsoft Foundry (hosted on Azure). Claude Platform on AWS goes halfway: it includes Claude Fable 5.2, 5.1 and 5 but names no Mythos model. Each remaining platform has models from both families. These lists describe support for async tools on the Messages API, which let a conversation go on during a slow tool call.